Whether a record can change decides which timestamp a poller saves in the Safety Cases API, a beta part of Anthropic's Compliance API. A Safety Notice (a message from Anthropic) never changes and offers neither `updated_at` nor `order_by`. A job calling `GET /v1/compliance/review/notices` therefore keeps the largest `created_at` and passes `created_at[gte]` plus `order=asc`. A Safety Case can close or get a notice later, so its job keeps the largest `updated_at` instead. That value goes out as `updated_at[gte]` on every run except the first, which sends no such filter.